CMEK, short for customer-managed encryption keys, lets an organization use a key of its own in Claude Platform or Claude Enterprise. With AWS KMS as the key provider, the organization creates the key, gives Anthropic access to it, and then puts it to use in Claude. Claude Code can carry out the setup when given this prompt:

```text
/claude-api help me configure a customer-managed encryption key with AWS KMS
```